Three pieces of information are what Claude is instructed to request when a user starts diligence meeting preparation without giving details: which company is involved, what type of meeting it is, and what the topic focus should be. The meeting types named are management presentation, expert call, and customer reference. If the user has already supplied details, Claude is to work from those instead. This rule is part of the `/dd-prep` slash command, found in the private-equity plugin of Anthropic's GitHub repository anthropics/financial-services.